# Troubleshooting: preparing an MCP server for Claude's Connectors Directory

These entries cover problems that connector authors can meet when submitting an MCP server through the developer portal at claude.ai/directory/manage.

## The portal wants a URL and my server runs locally

The **MCP connector** submission is for remote servers, meaning internet-hosted ones that can be reached over HTTPS, and the portal asks for an address that begins with `https://`. A local server isn't eligible by itself. Put it in a plugin if you want the directory to distribute it.

## I packaged my server as an MCP Bundle and can't list it

The directory has stopped accepting local servers packaged as MCP Bundles (MCPB), and its desktop extension listings are deprecated. The supported route for a local MCP server is to include it in a plugin.

## The portal flags some of my tools

Check the annotations on the flagged tools. Each tool needs a `title`, and each needs the applicable one of `readOnlyHint` or `destructiveHint`. The portal flags a tool when these are missing.

## Users must confirm every link that my connector opens

When a connector opens a web link with the `ui/open-link` capability, Claude shows an **Open external link** confirmation unless the destination has been declared. Provide a list of allowed link URIs with your submission so that users aren't asked to confirm each one. The list is optional, and links to web destinations outside it still work after a confirmation. List only origins and schemes that your organization owns, because other entries are removed during review.